Someone who has only asked Claude coding questions in chat, or who is just starting with Claude Code, fits the intended audience of one of Anthropic's free virtual sessions. So do engineers shipping in code written by others, along with software engineers, tech leads, engineering managers and directors working in platform, product, infrastructure or developer experience. The session aimed at them is the Claude Code Level 1 workshop, "From Ticket to Pull Request".